**The Operations Plugin for Claude: An Overview**

Operations is a plugin listed in the Claude plugin marketplace on claude.com. Its stated purpose is to optimize business operations, and its listing names five areas of work: vendor management, process documentation, change management, capacity planning, and compliance tracking.

The plugin contains six named skills, each aimed at one kind of operational task:

- capacity-plan
- change-request
- compliance-tracking
- process-doc
- process-optimization
- risk-assessment

The five areas and the six skill names overlap without matching exactly. Vendor management is one of the areas, yet none of the six skill names mentions vendors. Two skills, process-optimization and risk-assessment, carry names that are absent from the list of five areas.

To show how a person might use Operations, the marketplace page supplies one example prompt for each of four uses. For process documentation, the prompt is "Document our end-to-end order fulfillment process with decision points and SLAs", where SLAs are service level agreements. Vendor management is illustrated by "Compare proposals from three vendors and summarize trade-offs". The change management example reads "Draft a change management plan for our CRM migration", and the capacity planning example reads "Analyze our current team utilization and forecast hiring needs for Q3".

All four examples are ordinary instructions that open with a verb (document, compare, draft, analyze) and do not name a skill. Compliance tracking is the one area of the five that has no example prompt in that set, although the compliance-tracking skill is included in the plugin.